Priority Tier is the legacy Claude API service tier in which requests get prioritized computational resources and are handled ahead of all other traffic. Its stated aim is 99.5 percent uptime. That number is a target, and it concerns only usage inside the organization's committed capacity, because requests over the commitment are served at standard tier with best-effort availability. Priority Tier is open only to organizations with an existing commitment, since Anthropic no longer sells new ones.